**Where authorization lives for non-human identities**

Federation rules are the place where authorization is held for an organization's non-human identities in the Claude API. A rule references an identity, and the identity being referenced amounts to just two things, a name plus an organization. That is why it is described as a pure identity. The name for this object is service account, and it appears in the beta API as `BetaServiceAccount`, with an ID prefixed `svac_`.